Ahmed owns an electrical contracting firm on QuickBooks Payroll. One electrician shows as active but is out on paid leave. Another has a long list of pay rates from different kinds of work. Ahmed fears the first gets handled wrongly and the second gets totaled at the wrong rate.

The payroll-prep skill in Anthropic's small-business plugin gives two cautions for QuickBooks Payroll data that match his worries. First, employees carry an employment status separate from an active flag. Someone marked active can still be not-on-payroll or on paid leave, so Claude is to read both fields before putting anyone in the run.

Second, a single employee can hold a dozen or more pay rates, most sitting at zero hours. Totals should come from the rate that actually has hours against it rather than the first rate listed.